Claude Desktop on third-party (3P) is set up by installing the Claude Desktop app and giving it a configuration that points to your inference provider. The process has five steps:

1. Review the system requirements and check device readiness.
2. Prepare the inference provider.
3. Allow network access.
4. Deliver the configuration.
5. Install the app on users' devices and verify the deployment.

Before a rollout, you can try Claude Desktop on 3P by setting up a single machine.